A business journalist is writing about whether AI only speeds up existing engineering work or lets teams take on tasks they used to skip. She needs an executive's own words on the question.

Andrew Baker, Group CIO at the South African bank Capitec, gave them in Anthropic's customer story on Capitec. Speaking of the work that the bank's engineering now reaches with Claude, he said: "The stuff that we get to now, we couldn't have dreamt of getting to." The story supplies examples she could cite beside the quote. Claude Code found the cause when one message out of a billion in a day was delayed by three seconds. In agentic testing, Claude has already found faults no human tester would have tried. Internet banking, which Capitec had resolved to fix every year without finding the people, went to production in November 2026.